An engineering manager, Ingrid, notices gaps in her repository's automated feedback. An unfinished pull request marked as a draft got no comments, a one-word typo fix got none, and a pull request Claude commented on yesterday got nothing new after today's push. She suspects the setup is broken.

These cases match how the `code-review` plugin's skill works when run through the Claude Code GitHub Action with `/code-review:code-review`. Claude skips draft pull requests and closed ones. It also skips pull requests that it judges not to need a review, such as automated or trivial ones, and pull requests that already have a comment from Claude. For the draft, listing `ready_for_review` among the workflow's `pull_request` types starts a run when the author marks it ready for review.